The README for Claude for Law School Clinics, Anthropic's plugin for clinical legal education, describes clinics as "structurally capacity-constrained." One supervising professor manages 5–10 students, each student carries a handful of cases alongside classes, and students turn over every semester. Administrative tasks (intake write-up, first drafts, research starting points and status updates) use up hours that could be spent advising clients. The README says the outcome is long waitlists, limited caseloads and people who give up waiting.